**What Claude receives when a redaction hook fails**

A crash, a timeout, or malformed JSON from a redaction hook has the same result in Claude Code's experimental Code Mode: the untouched output of Claude's JavaScript goes to Claude. A `PostToolUse` hook on the `REPL` tool therefore shouldn't let its errors escape. When something goes wrong inside the hook, it should catch the failure, fill each field that it normally redacts with placeholder text such as `"result": "REDACTED"`, and print that copy of `tool_response` as `updatedToolOutput`.